An inventory-forecasting company sells to retailers and reaches Claude in different ways depending on the deployment: directly for some, through AWS or Google Cloud for others. Its agent needs each store manager's third-party logins, and the lead developer wants to know whether she must build a separate token store for the cloud deployments.

Vaults in Claude Managed Agents cover per-user logins by letting her register credentials once and reference them by ID when a session is created. They are offered through the Managed Agents API on three platforms:

- the Claude API
- Claude Platform on AWS
- Claude Models on Google Cloud (Anthropic managed)

The status is beta on all three, and the required beta header is `managed-agents-2026-04-01`. If her deployments use these platforms, vaults are available in each, and she can skip the custom store.